Every Friday, Stefan reads vendor proposals line by line with the company purchasing policy open beside them, marking anything that doesn't match. He writes a little code on the side and wonders whether an agent could attempt that comparison. He has Anthropic's agent-sdk-workshop repository to practice in.

The Freeform breakout, the workshop's build-your-own exercise, lists a compliance review agent as one idea. It combines `knowledge` with the `verifier` sub-agent, a helper agent, to check documents against policy.

Nothing is pre-selected in Freeform, so Stefan sets this up in `config.py`. He uncomments `knowledge`, writes a three-sentence system prompt and runs the breakout from the repo root:

```bash
./workshop breakout freeform
```

Following the advice to add one thing at a time, he brings in `verifier` next and runs again. The mock data he either copies from another breakout or writes himself.